**Q: I signed in to Claude for Government on a couple of machines. Is there somewhere I can see all my logins and kick one off?**

Yes. Open the **Sessions** tab in the Claude for Government web portal. A session is created each time you sign in, whether in a web browser or in one of the Claude applications, so every sign-in that is still active appears there. The tab also lets you sign out of any listed session remotely, so you don't need to be at the other machine to end it. Anyone with a Claude for Government account can use this tab for their own sessions; it is not limited to administrators.